**We normally host internal services on a private IP, port 8443, with a cert from our own CA. Will that work for an Inference hooks server?**

All three choices need to change. Inference hooks, available only to Claude Enterprise organizations, require an AI security server (the service that returns allow or deny verdicts) that Anthropic can reach from outside:

- The URL must be `https://` on port 443.
- The host must be publicly routable. Private, loopback, and carrier-grade NAT ranges are refused at connect time.
- The certificate must validate against the public CA trust store.

Your application can still listen on another port if a TLS-terminating reverse proxy on a host you control serves the public URL on 443.